Finding out which agent used how many tokens in Claude Managed Agents (beta) can be done in the Claude Console: open `platform.claude.com/spending/api-usage`, the **Usage** page, and switch **Group by** to **Agent**. Session consumption is part of the organization-wide totals on that page. It likewise counts toward the totals displayed at `platform.claude.com/spending/cost`, which is the Console's **Cost** page.